Among Claude Fable 5.2, Opus 5.6, Sonnet 5.6, and Haiku 5.5, only one model defaults to `high` effort on the Claude API, and it also has the highest base price, at $8 input and $40 output per million tokens. That model is Claude Fable 5.2. Its knowledge is most reliable through June 2026, its adaptive thinking is always on, and it pairs a context of 1M tokens with up to 128K output tokens on the synchronous Messages API.